# An image library that runs code when installed

Fatima's thumbnail plugin depends on `sharp`, which has an install script, and on another library whose lockfile entry shows `hasShrinkwrap`. Her organization has Verified status, and she is pinning the MCP server's npm packages with `package-lock.json` for the Claude plugin directory.

The npm lockfile form allows no package that bundles other packages or ships its own lockfile, shown by `bundleDependencies` or `hasShrinkwrap` in its lockfile entry. For that library, Fatima must pin a version without them or ship the code in the plugin.

Packages with install scripts are also excluded, apart from these stable versions or later, with their optional packages in the lockfile: `core-js` 2.6.12, `core-js-pure` 3.26.0, `esbuild` 0.18.20, `fsevents` 2.3.2, `protobufjs` 7.2.5 and `sharp` 0.33.5. Her `sharp` dependency qualifies at a stable 0.33.5 or later, provided its optional packages are listed.